**Moving Claude Code's internal temp files to another directory**

By default, Claude Code bases its internal temp files on `/tmp` when running on macOS, and on `os.tmpdir()` when running on Linux or Windows. To relocate them, supply a path in the environment variable `CLAUDE_CODE_TMPDIR`. The path is extended with `/claude-{uid}/` on Unix or `/claude/` on Windows. Project and local settings cannot make this change, because Claude Code ignores the variable there; use the shell, user settings, or managed settings. Inside a settings `env` block, write an absolute path, since `~` and `$HOME` stay as typed.

```json
{
  "env": {
    "CLAUDE_CODE_TMPDIR": "/home/you/claude-temp"
  }
}
```